Marguerite is a platform administrator drawing up a runbook that several Claude organizations in her company group will share. One step removes outdated callback registrations through the API, and she wants to know whether that step applies to every organization and how settled the feature is.

The step uses organization webhook endpoints in the Claude API, through `DELETE /v1/organizations/webhooks/{webhook_endpoint_id}`. Two limits belong in her runbook. Organization webhook endpoints are in beta, and they are not available to organizations with HIPAA readiness enabled. Any organization in that state has to be left out of the step.

For the remaining organizations, she notes that each request needs the beta header `anthropic-beta: webhooks-2026-10-07`, and that Anthropic turns the feature on per organization. A request with no such header, or from an organization not yet turned on, returns `404`.